At a customer-support software company, the system prompt carries a comment naming the content team as its owner, and the Claude model is fixed by a contract with a client. A backend developer wants faster replies but fears that an automated pass will rewrite the prompt or swap the model.

The `/claude-api latency-optimize` workflow leaves anything that looks owned or pinned as it is by default. A prompt someone owns and a model pinned by contract both fall in that group.

The workflow doesn't skip them silently. It names the untouched items along with the first change it proposes, so the developer sees what was assumed to be off limits. It states the assumption and carries on, asking only if the code makes the matter doubtful.